**Q: Hackathon starts tomorrow and I have no time to benchmark anything. Just name one Claude model for a coding agent.**

Claude Opus 5.6, which you call on the Claude API as `claude-opus-5-6`. Anthropic recommends it as the starting point for most workloads when you're unsure what to pick, and it is built for long-running agentic coding and knowledge work, which describes your project well. Check one thing first: if your organization uses zero data retention, read the data retention requirements before you choose Claude Opus 5.6.